A wedding speech drafting tool prints Claude's words as they arrive. Its developer glues the fragments into a string by hand and still lacks a whole message to store with the order.

The streaming helper `client.messages.stream(...)` in the Anthropic Python SDK replaces that glue. It is a context manager offering accumulation, SDK-specific events, the accumulated text and the final message. With the async client:

```python
import asyncio
from anthropic import AsyncAnthropic

client = AsyncAnthropic()


async def main() -> None:
    async with client.messages.stream(
        max_tokens=1024,
        messages=[{"role": "user", "content": "Draft a best man toast"}],
        model="claude-opus-5-6",
    ) as stream:
        async for text in stream.text_stream:
            print(text, end="", flush=True)

        message = await stream.get_final_message()
        print(message.to_json())


asyncio.run(main())
```

`stream.text_stream` yields the text for display, `await stream.get_final_message()` returns the finished message, and `message.to_json()` puts it in printable form.